When a memory moves to a different path within its memory store, its ID, shaped like `mem_...`, stays the same. That ID is the value passed to retrieve, update or delete the memory, which is a text document held in the store. In the `anthropic_beta_bedrock_memory` data source of the Anthropic Terraform provider, the ID goes in through the optional String argument `memory_id` and can be read back from the read-only attribute `id`.

```hcl
memory_id = "mem_..."
```